Two symptoms in tool use with the Claude Messages API point to different edits. If Claude sends a value with the wrong type or format, such as `0142` in place of `MEG-2026-0142`, the developer states the format in that parameter's own description inside `input_schema` and adds `input_examples`, which must be valid against the schema. If Claude picks the wrong tool or calls more tools than needed, the developer combines overlapping tools and spells out each tool's job and when to use it in the tool's `description`.